**We're in a hurry. Is testing the surviving install optional when we remove one from a Claude Enterprise MCP tunnel?**

It can be skipped in one situation only: calls already fail on every install. Otherwise, test a remaining install before you stop the departing one.

You need a member of your organization for this. The member opens their connector settings in claude.ai, finds the connector, clicks **Connect** to sign in, and asks Claude to use one of the connector's tools. You then read the `mcp-proxy` log of a remaining install. Keep repeating the test until that log shows `request completed` with status `200` or `202`. A line on the departing install doesn't count, because the test concerns an install that stays.